**Start fresh conversations for tool edits when stepping up from Haiku to Claude Sonnet 5.6**

Edits to tools or to the system prompt should take effect only in conversations that begin after the change. The rule comes alongside three fixes: `auto` with strict tools stands in for forced tool use, batch requests stay at or under 128,000 output tokens, and a rejected advisor is exchanged for another, with advice now encrypted. This combination is what the Claude Sonnet 5.6 migration asks, beyond its common steps, of code that currently calls Claude Haiku 5.5.